**Q: Why does Claude for Manufacturing onboarding keep marking values as "inferred" when they came straight from my own files?**

The `onboarding` skill has a guardrail, "mined is not confirmed". It tells Claude to treat every value read from a file as inferred until you say yes to it in the step it routes to, and to show it labelled that way with the file named, because a bare value reads as settled. The skill's example: "three shifts, 07:00 / 15:00 / 23:00 (inferred, from Fairview-shift-calendar-2026.txt)". One question is asked directly in Step 4 regardless, the production-day boundary, because a calendar shows when shifts start but not which day the 23:00 shift's output belongs to.